The chart style guidelines in the initiating-coverage report template, from Anthropic's financial-services repository, set basic rules for the charts of an equity research initiation report. They ask for one consistent color scheme throughout, built from 3-5 brand colors, and for professional fonts such as Arial, Calibri or similar. Every chart needs clear labels and legends, and each one carries a source citation at the bottom.